**My notes say a scheduled callback in the Zoom Contact Center Android SDK is set up with the API key. Did I write that down correctly?**

Yes. According to the Contact Center Android SDK lifecycle guide in the partner-built Zoom plugin, which lives in Anthropic's knowledge-work-plugins repository, a scheduled callback channel is initialized with `apiKey` and then launched with `fetchUI()`. The key goes into the `ZoomCCItem`, the item passed to `service.init(item)`, which in general takes either `entryId` or `apiKey`. The guide lists just those two launch steps for scheduled callback. It does not list a `login()` call for this channel, unlike Chat and ZVA, where `login()` comes before `fetchUI()`.